Code that parses a Claude organization's rate limits handles two top-level fields: `data`, which holds the entries, and `next_page`, shown as `null` in Anthropic's sample response. Inside an entry, `group` identifies the rate limit group, `models` names the models covered, and `limits` pairs each limiter `type` with its `value`, as in `{ "type": "requests_per_minute", "value": 4000 }`. An entry is also tagged `"type": "rate_limit"` and has its own `id`, such as `rlt_016qriyigbdebqkzhMujdHkX`. This is the response shape of the Rate Limits API organization endpoint, `/v1/organizations/rate_limits`, which requires Admin API credentials.